Kenji, a mobile developer, requires that Claude Code keep working until a migration is verified. One worry holds him back: if the target service has been retired, the requirement can never be met, and he does not want Claude sent back to work on it again and again.

A prompt hook (`type: "prompt"`) on `Stop` or `SubagentStop` covers both cases. When the evaluating model returns `ok: false`, the reason is fed back to Claude and the turn continues. When the model also judges that the condition can never be satisfied, it can add `impossible: true`:

```json
{
  "ok": false,
  "reason": "The target service has been retired",
  "impossible": true
}
```

Claude Code then allows the stop and the turn ends. This field has narrow reach: agent hooks (`type: "agent"`) ignore `impossible`, and so do all events other than `Stop` and `SubagentStop`.